`PluginMarketplaceValidationReport` is the object returned by Validate Plugin Marketplace Archive in the Claude Plugins API (Claude Enterprise only, and not with HIPAA readiness enabled). Its `type` is always `plugin_marketplace_validation_report`. It states whether `marketplace.json`, the file declaring the marketplace's plugins, is well-formed, which plugins a synchronization into claude.ai would skip and why, and which have warnings. It is not a stored object, so none of it can be retrieved afterwards. The call records nothing on the Compliance API activity feed.